# Troubleshooting: the Claude Code Remote Control server won't start or misbehaves

These checks apply to `claude remote-control` (alias `claude rc`), the Claude Code CLI command that waits for connections from claude.ai/code or the Claude app.

**The server exits with an error and the command includes `--sandbox` or `--no-sandbox`.** Claude Code v2.1.300 removed both flags. Delete them, and enable sandboxing in a settings file if the sessions should be sandboxed.

**A global flag sits before `remote-control`.** Inspect wrapper scripts as well as what you typed. Claude Code never forwards such a flag to the sessions that the server creates. The server starts anyway with some of them, such as `--verbose` or `--model`, and refuses to start with any other.

**`--capacity` appears with `--spawn=session`.** That pairing is not allowed. The `--capacity <N>` flag limits concurrent sessions and defaults to 32, whereas `--spawn=session` serves exactly one session.

**You can't recall a flag.** Run `claude remote-control --help` to print the list. Before v2.1.302, this command returned an error instead if you lacked an eligible sign-in.

**The cause is still unclear.** Collect logs with flags placed after `remote-control`:

```bash
claude remote-control --verbose --debug-file ./rc-debug.log
claude remote-control --debug=bridge:api,bridge:work
```

`--verbose` displays detailed connection and session logs, and `--debug-file <path>` sends debug logs to the given file. The `-d` or `--debug` flag turns on debug logging for the server and requires v2.1.282 or later. A category filter must be attached with `=`, as in the second command.